Priya, a contractor building a video library tool for a small agency, wants one list of every call Zoom offers for short recorded videos, and she wants to know whether she can trust the paths in it.

The partner-built Zoom plugin for Claude, in the anthropics/knowledge-work-plugins GitHub repository, has such a list. The file is `clips.md`, kept in the `references` folder of the plugin's rest-api skill. It is an endpoint inventory for the Zoom Clips API, meaning a catalog of HTTP methods, paths, summaries and operation IDs.

The paths were not written from memory. The file mirrors the official Zoom API Hub OpenAPI document for Clips, and its methods and paths are generated from that document's `paths` object. When Priya reads `GET /clips` in `clips.md`, she is reading an entry taken from Zoom's own specification.